A `toolu_...` ID is the wrong value for confirming a tool call in Claude Managed Agents, and passing one is a common mistake. The `tool_use_id` field of `user.tool_confirmation` expects the ID of the tool-use event that asked for permission. That is `event.id`, which typically has the form `sevt_...`. In the TypeScript SDK the value is copied straight from the streamed event:

```ts
await client.beta.sessions.events.send(session.id, {
  events: [{
    type: 'user.tool_confirmation',
    tool_use_id: event.id, // typically sevt_..., not toolu_...
    result: 'allow',
  }],
})
```